It is the first week of term, and Mr. Okafor, a third-grade teacher, is looking at the paperwork that comes with his class list. He would rather spend that half hour planning a reading lesson, and he asks a colleague whether classroom software has started helping with this sort of chore.

His colleague mentions Sidekick, the AI teaching assistant from ClassDojo. Anthropic's November 2025 article "Building AI agents for startups" described ClassDojo as an education platform serving 45 million users across 90% of US elementary schools, and said it uses Claude to power Sidekick. According to the article, Sidekick compresses admin work that used to take teachers 20-30 minutes per class roster down to seconds. Anthropic used ClassDojo to illustrate how AI agents eliminate busywork and reduce administrative overhead.